The warehouse-scheduling tool at a flower wholesaler already has an AWS access key, secret key and session token in its environment, and its developer wonders which SDK client can use them to call Claude. Two SDK routes reach Claude in Amazon Bedrock on the `bedrock-mantle` endpoint. The standard `Anthropic` client with a custom base URL works only with a bearer token. Signing requests with SigV4, the AWS signature scheme, requires the dedicated client, named `AnthropicBedrockMantle` in Python and TypeScript. This tool needs the dedicated one, installed for TypeScript with `npm install @anthropic-ai/bedrock-sdk`:

```typescript
import { AnthropicBedrockMantle } from "@anthropic-ai/bedrock-sdk";

const client = new AnthropicBedrockMantle({
  awsRegion: "us-east-1"
});
```

If `AWS_BEARER_TOKEN_BEDROCK` is set and no credentials are passed to the client, that token takes priority over the AWS credential chain.